**Members get through the identity provider's login screen fine, so our firewall team says the MCP tunnel isn't involved. The Claude Enterprise connector still sits unconnected. Who's right?**

The tunnel is probably part of the answer. A browser finishing OAuth sign-in shows only that the member's browser reached the sign-in page. The usual cause of your symptom is a token endpoint that Claude itself can't reach, so the token exchange never happens. Send that exchange through the tunnel: add a tunnel route for the authorization server, then, with an Owner (Owner or Primary Owner), point the Tunnel OAuth configuration's **Token endpoint** at the route's tunnel hostname. Tell members that they have to connect again once the change is done.